Two short pieces of text are all that Claude begins with for an Agent Skill attached to a Messages API request: what the Skill is called and how it is described. Both arrive in the system prompt. The longer material, the complete instructions in the Skill's folder, stays unread until the moment it is needed. The first part is known as metadata discovery, and the later loading of a relevant Skill is known as automatic use.